Asking the agent to stop, or simply waiting, are the two routes to a clean archive or delete when a Claude Managed Agents session has work still open. The work in question is a workflow run. If a user requests deletion while two runs are open, the client either has the agent stop them or holds off until both have ended. Reading `idle` from `sessions.retrieve()` is insufficient here, since an open run can still cause a 400 and a successful archive would end it.